**Three screens and one endpoint: what happens when Security Center is turned off**

At ten in the morning, an Owner opens **Security posture** under **Organization settings** in claude.ai (https://claude.ai/admin-settings/security-center). The page that loads is headed **Security Center**. She opens the actions menu at the end of the header row and chooses **Turn off Security Center**. Here is what follows for each party.

*The Owner.* Her page shows no results and displays **Security Center is off**. Because she may turn the page off and on, a **Turn on** button appears too.

*A member with **Can manage**.* His only access comes from the **Security posture** row on his custom role's **Admin permissions** tab. He gets the same empty page and the same message, but no button. A notice tells him to ask an organization owner to turn the page on. A member with only **Can view** from that row gets the identical treatment.

*A member whose custom role has **Owner access**.* She sees the message together with the **Turn on** button. The notice shown to her colleague names an organization owner, yet she can restore the page, and so can a Primary owner.

*A nightly job that calls the Compliance API.* Its request to the Security posture endpoint now returns 404 for this organization, and keeps doing so until the page is turned on. Giving the job's maintainer a role on the page would not in itself change the response, because the Compliance API does not check any member's access to the page when it answers a call. Someone entitled to press **Turn on** has to do so.